One page-supplied tab value needs work from your application before it is reported, and another is damaged by a well-meant extra step. In the browser use tool (`browser_toolset_20260801`) on the Claude API, a tab's address passes to Claude exactly as you sent it, so sanitizing it is your job. A tab's name is different: the API escapes double quotes and backslashes during rendering, and escaping them first leaves Claude with doubled escapes. Suspicious names can still be truncated or dropped. These are the `url` and `title` fields of the `tabs` entries in a `browser_state` block.